**Q: My MCP client got back `"resultType": "input_required"`. Is that an error?**

It isn't. That value marks an `InputRequiredResult`, part of the Multi Round-Trip Requests pattern in the 2026-07-28 Model Context Protocol specification. It is a type of `Result`, delivered in the JSON-RPC `result`, and it means the server needs additional input before the request can be completed. It has two optional fields: `inputRequests`, an `InputRequests` map of requests your client must fulfill, and `requestState`, an opaque string meaningful only to the server.

```json
{
  "jsonrpc": "2.0",
  "id": 1,
  "result": {
    "resultType": "input_required",
    "inputRequests": {
      "github_login": {
        "method": "elicitation/create",
        "params": {
          "mode": "form",
          "message": "Please provide your GitHub username",
          "requestedSchema": {
            "type": "object",
            "properties": { "name": { "type": "string" } },
            "required": ["name"]
          }
        }
      }
    },
    "requestState": "AEAD-protected blob"
  }
}
```

Gather the input, then retry the original request.